The verification checklist for Step 1 (Extract Historical Financials) of Task 2 in Anthropic's initiating-coverage skill has five items. All three financial statements are extracted for 3-5 years. Numbers reconcile across statements, with net income tying. Key metrics are calculated correctly. The Excel file is saved and can be opened. Data sources are documented, including 10-K dates and page numbers.